**Our repo is private, so I figured checking in the state file for our Anthropic resources is harmless. Any objection?**

Yes: never commit `.tfstate` files, and a private repository is no exception. State for the Anthropic Terraform provider belongs in a remote backend that is encrypted, versioned, access-logged and access-controlled, has locking, and is readable only by the pipeline that applies it.

Two other kinds of files need similar care. Treat saved plans as secrets, and do the same for any state or plan artifacts that your CI system produces. The file that you should commit is `.terraform.lock.hcl`, which records the provider release so that every machine uses the same one.